Marisol coordinates volunteers for a community garden, and the group keeps its plot assignments in an app that runs on the Internet Computer. She already signs in to that app with Internet Identity, and she wonders whether she could simply ask Claude about it while she drafts the spring newsletter.

The Claude marketplace has a listing called Internet Computer that addresses this. Its integration is named ICP MCP, where ICP is short for Internet Computer. The listing describes its purpose in one line: "Ask questions and perform actions across Internet Computer (ICP) apps using your Internet Identity." It also says that ICP MCP connects Claude to ICP applications and to Cloud Engines.

To start, Marisol opens the listing at https://claude.com/marketplace/plugins/icp and selects "Add to Claude". One condition decides whether the garden's app is reachable: existing apps must explicitly enable agent access.